RingCentral Phone for Claude has five contact and directory tools on its Claude marketplace listing. Three deal with contacts: `platform_list_contacts`, `platform_list_favorite_contacts` and `platform_read_contact`. Two deal with the directory: `platform_list_directory_entries` and `platform_read_directory_entry`. Looking up contacts is one of the tasks that the listing says the plugin supports.